A customer of a deployment-pipeline product complains that an intern's experimental agent could reach the release tools. The product's OAuth server had confirmed only that the token came from the customer's organization. A teammate suggests admitting agents named "Release bot".

For workload authorization grants in Claude Managed Agents (short-lived JWTs identifying an agent; beta, available by request), checking the issuer alone lets every agent in that organization get access. The server must also apply the customer's policy to the calling agent, and it can restrict access by the `workspace` or `agent_id` claim.

The teammate's idea relies on the `nickname` claim, which must not be used for authorization. To identify an agent, the server uses `iss` and `sub` together: the customer's issuer URL plus the agent's identifier.